By default, a Claude Managed Agents session lacks the mode in which the agent reads messages and carries on working during tool calls. That mode is recommended for new sessions and can be turned on only at creation, not afterwards. Before adopting it, check the client's tool-answering logic, since the way calls are answered differs. The parameter is `async_tools`, shown with the TypeScript SDK:

```ts
await client.beta.sessions.create({
  agent: agent.id,
  environment_id: environmentId,
  title: "Hello World Session",
  async_tools: { type: "enabled" },
});
```